**`guardrail_trace` and `amazon-bedrock-*` request fields**

`guardrail_trace`, the Claude apps gateway setting that logs which Amazon Bedrock guardrail filter fired (Claude Code v2.1.314 or later on the gateway server), also affects which request bodies an upstream accepts. On an upstream that sets it, the gateway answers 400 when a client includes an `amazon-bedrock-*` field, such as `amazon-bedrock-guardrailConfig`, in the body of a `/v1/messages` request.